**Q: I assumed report-pack works out its own cash and pipeline figures for the snapshot under my report. Is that right?**

No. The snapshot under your report is the pulse, and it comes from a separate skill named `business-pulse`. The report-pack skill in Anthropic's Small Business plugin tells Claude not to recompute the pulse numbers, because `business-pulse` owns them. The stated reason is to keep one set of figures. After the report pack runs, Claude invokes `business-pulse` for the same period and gets back cash, sales trend, pipeline, a watch list and the one thing needing attention. Report-pack then presents that output as context in two or three lines instead of calculating its own version.